**Troubleshooting: 400 error after adding `inference_geo` to a Messages API request**

**Symptom.** A `POST /v1/messages` call that used to succeed returns a 400 error once its body includes this field:

```json
"inference_geo": "us"
```

**Cause to check first.** `inference_geo` chooses where inference runs and belongs to data residency, which is limited to select Claude models. Older models do not support the parameter, and requests to them that include it return a 400 error.

**Fix.** Remove the parameter, or switch to a supported model. The following models have data residency through the Messages API on each of the Claude API, Claude Platform on AWS and Claude Models on Google Cloud (Anthropic managed):

* **Opus:** Claude Opus 4.6, 4.7, 4.8, 5, 5.5 and 5.6.
* **Sonnet:** Claude Sonnet 4.6, 5, 5.5 and 5.6.
* **Haiku:** Claude Haiku 5.5 (`claude-haiku-5-5`), the single Haiku entry.

If the workload will later become an agent, note that the six Opus versions also support data residency in Claude Managed Agents, on the Claude API and Claude Platform on AWS.

**Take care when the replacement is a Mythos model.** Support differs by platform. Claude Mythos 5, 5.1 and 5.2 have data residency on the Claude API and on Claude Models on Google Cloud (Anthropic managed), but Claude Platform on AWS does not list them. Across the three platforms, the first-party Claude API supports the most models, the Google Cloud (Anthropic managed) list lacks only Claude Mythos Preview, and the AWS list has no Mythos model at all.

**After the switch.** Expect US-only inference on Claude 4.6 and later models to be priced at 1.1x the standard rate.